**`ant auth login --scope org:admin`**

The command `ant auth login --scope org:admin` provides an OAuth access token with the `org:admin` scope, which is the credential that the Claude platform's beta federation issuer endpoints require.

```
ant auth login --scope org:admin
```

It is one of two sources for that token. The other is a workload identity federation (WIF) rule. Admin API keys are not an alternative, because the endpoints under `/v1/organizations/federation_issuers` do not accept them.